**Allowing edits in the right settings file**

A technical writer, Yuki, wants sessions to edit files in her documentation repository without asking each time. The runner's operator offered a snippet from the host's own configuration, and she wonders whether she can commit it unchanged.

In Claude Code self-hosted environments (public beta on Team and Enterprise plans), where a runner process executes cloud sessions, the form of a file-tool permission rule depends on which file holds it. In the repository's committed `.claude/settings.json`, Yuki scopes the rule to the workspace:

```json
{
  "permissions": {
    "allow": ["Edit(/**)"]
  }
}
```

A single leading slash is relative to the project root. A bare rule with no path, such as `"Edit"`, is acceptable only in the `settings.json` on the runner host. Committed to a repository, it would grant writes anywhere on the host, and the runner's write-scope confine guard would flag the session.